**Retired models in the `/model` list**

*Q: An older model vanished from `/model` in Claude Code. A colleague still sees it in hers. What gives?*

If that model has been retired, there's a straightforward explanation. Claude Code 2.1.336 (December 3, 2026) changed `/model` to leave out retired models, with a single exception: the model currently in use stays in the list even when it is retired. Your colleague may be using that model right now, which would keep it visible for her while it's omitted for you. She could also be on a version from before the change. Each of you can run `claude --version` to compare installed versions.